When several agents use one shared memory at the same moment, the concern is that one agent's write could replace another's. Anthropic states that multiple agents can work concurrently against the same store and not overwrite each other. This concurrency behavior is part of the built-in memory for Claude Managed Agents.